**Can first-draft memos start without me kicking off each one by hand?**

Yes, through a scheduled task in Claude Cowork. Either ask Claude to set one up or open **Scheduled** in the sidebar. This example uses `/research-memo`, a custom skill you first save from your own memo workflow with your house format, citation style and jurisdictions built in:

```
Set up a scheduled task for weekdays at 9am: check Research/Intake for new requests and run /research-memo on each one, saving the memo to a subfolder named for the question.
```

Every weekday at 9am, that task runs the skill on each new request in Research/Intake and saves the cited legal research memo to a subfolder named for the question.